A freight broker has three internal tools, each reaching Claude through a different cloud provider. One engineer must move all of them to Claude Opus 5.6 and wonders whether a single set of steps will do.

Each cloud platform has its own item in a Claude Opus 5.6 migration:

- **Amazon Bedrock:** check your endpoint and your regional prefix. This holds from any starting model.
- **Microsoft Foundry:** create a deployment hosted on Anthropic, again from any starting model.
- **Claude Models on Google Cloud (Google managed):** use a global or multi-region endpoint if you are coming from Claude Opus 4.6, 4.5, or 4.1.

The broker's quoting tool runs Claude Opus 4.5 on Google Cloud, so it needs a global or multi-region endpoint. The dispatch tool on Bedrock gets an endpoint and prefix review, and the invoicing tool on Foundry gets its Anthropic-hosted deployment.